**I assumed any MCP request could come back as a task. Which methods really support it?**

Just one: `tools/call`. SEP-2663 (created 2026-04-27), the proposal for the MCP Tasks extension, lists it as the only method with task-augmented execution, meaning the server can return a handle to poll instead of the final result.

Avoid wiring your code so tightly to tool calls that nothing else fits. The proposal notes that tasks may be extended to other request types, and says implementations SHOULD be designed to accommodate them in future revisions. Because SEP-2663 is preserved as a historical record and does not reflect later changes, read the current MCP specification for the up-to-date list.